Reviewing search terms and wasted spend, researching keywords, producing Google Ads reports and auditing an account are all among the uses of one skill in Markifact's plugin for Claude. The same skill handles changes to campaigns, ad groups, keywords, budgets and bids, working with Google Ads through Markifact. In the Google Ads by Markifact plugin, it is called `google-ads`.